**Three workflow runs are open in one session on our self-hosted Claude Managed Agents server. At 64 agents each, I expected 192 at once. Why don't we get there?**

The per-run number is only one of two caps. `workflows.max_live_threads_per_run` (`CMA_WORKFLOWS__MAX_LIVE_THREADS_PER_RUN`, default `64`) limits the agents that a single run has at once. A second setting, `workflows.max_live_threads` (`CMA_WORKFLOWS__MAX_LIVE_THREADS`, default `128`), limits the agents that all of one session's runs have at once, taken together.

With the defaults, your three runs share 128, and none of them can exceed 64. Reaching 192 means raising `workflows.max_live_threads`. That's possible with `store.backend: postgres`, where the maximum is `2000`. With `memory`, the maximum is `128`, so the default is already at the ceiling.